A `compaction` block, the signed summary produced by Claude API on-demand compaction (beta `compact-2026-09-04`), stays at the front of the history on every request after it is adopted. To compact a second time, send the `compaction` field on a request that begins with the current block:

```json
"compaction": {"type": "summarize"}
```

After the new block arrives, send only that one and discard the old. A request that carries more than one `compaction` block is rejected with a 400.